Getting subtitles along with a video transcript takes a request from the user, and getting the video to the transcriber takes either an attachment or a link to the file. Those are the usage terms of Video to Text, the plugin that Pagespool makes for the Claude marketplace. Without a request for subtitles, its output is the transcript, with times and speakers, in the chat or as a file.